`requires data sharing` is text found in the message of a 403 error from Claude Models on Google Cloud (Google managed). Requests to Claude Opus 5.6 keep returning that error until data sharing is turned on, with one exemption: projects approved to use the model with zero data retention. Data sharing gives Anthropic access to the prompts you send to Claude Opus 5.6 and to the responses it returns.